**Our first `axt-verify` report shows a batch of "Not logged" events but exits `0`. Which of those should worry me?**

Check their dates. Not logged means the Activity Feed served the event without `transparency_log_leaf_index`, its position in the Access Transparency transparency log (in beta). `axt-verify` lists these events but doesn't fail the run because of them.

A missing index is expected in two situations only: while your organization is not enrolled in Access Transparency, or when the event was recorded before your organization's log was created. An event without an index that is dated after the log's creation and falls in an enrolled period is not expected. The exit status won't reveal it, so read the not-logged list in the summary or the `--json` output.